**Terraform seems to ignore my Anthropic profile**

*I set `ANTHROPIC_PROFILE` in our job, and I assumed a profile beats any old API key lying around. The provider would at least warn me about a conflict, right?*

Both assumptions are wrong. With the Anthropic Terraform provider on the Claude API, an `ANTHROPIC_API_KEY` or `ANTHROPIC_AUTH_TOKEN` environment variable that is set wins over a profile, and no warning is printed. The exception is a provider block that sets the `profile` argument, which then ignores every other credential in the environment.

Whether you intend to use a Workload Identity Federation profile in a pipeline or an `ant auth login` profile at a terminal, remove those variables from the job or shell:

```bash
unset ANTHROPIC_API_KEY ANTHROPIC_AUTH_TOKEN
```